**Opening an interactive Claude Code session, with or without a first prompt**

A developer who already knows the opening question can hand it to Claude Code at launch instead of typing it afterward. The text goes in quotes directly after the command name, and the session that follows is interactive:

```bash
claude "explain this project"
```

This form is written generally as `claude "query"`. When there is no opening question to pass along, the command-line interface starts the same kind of interactive session from `claude` alone.